To avoid guessed field names in SDK calls, Claude is told to load the `/claude-api` skill before anything else and rely on its Managed Agents API reference for every call it writes or edits. Next it takes the user step by step through `./skill.md`. Extensions wait until the base bot is working; Claude then asks which ones the user wants, if any, and changes `setup/agent-config.ts`, `setup/create-agent.ts` and/or `src/managed-agents.ts`. These setup and debugging instructions come from the `CLAUDE.md` file of the Chat SDK × Claude Managed Agents quickstart.